An instructor shares one laptop between workshop groups. Yesterday's group told the briefing agent to use bullet points, and today it still loads that preference, even though he closed the terminal and opened a new one.

Restarting doesn't clear it. In the guided demo of Anthropic's Agent SDK workshop, a Python agent built on the Claude Agent SDK, memories saved while `ENABLE_MEMORY = True` are written to `memory_store.json`, and they persist through terminal restarts. He can open that file to read the raw store and see what the last group left behind.

There are two ways to reset it. He can delete `memory_store.json`, or he can run this command:

```bash
./workshop reset
```

The next `./workshop demo` run then starts without the earlier group's preferences.